A property-management platform sorts maintenance requests with Claude, attaching the same thick building handbook each time. A cron task sends a handful of requests at the top of the hour and then goes quiet. The handbook seems to be reused far less often than the developer expected.

Timing is the likely culprit. The jobs run on the Message Batches API with prompt caching, the handbook being marked with `cache_control`. A cache entry has a 5-minute lifetime, so a long silence lets it expire before the next wave arrives.

Maintaining a steady stream of requests prevents entries from expiring and raises the likelihood of cache hits. The developer can replace the hourly burst with submissions spread evenly enough to avoid long gaps. Hits remain best-effort even then, because batch requests are processed asynchronously and concurrently, so steady traffic improves the chances without guaranteeing a hit.